"We went from 60 to 90 percent in four rounds," reports a developer whose Claude app turns plain questions into SQL. In every round, all the failing transcripts were read, the prompt was patched, and the same cases were scored again.

That number overstates the gain. In the `/claude-api hillclimb` workflow, the analyzer reads transcripts to propose changes, and by design it fixes the specific cases it sees. Scoring those cases rewards overfitting.

The workflow splits the prompt set so that the reported score comes from cases the analyzer never read. By default there are two parts. *Train* holds the transcripts the analyzer reads each round. *Test* is scored every round but never opened by the analyzer, and its score is the headline. The split is drawn at random, stratified by `tags[0]` (each case's primary grouping key), never by baseline score. The result that counts is the test-set change from the starting point.